**Finding setup help, tool reference and SDK docs in GoodMem**

Setup guidance, the full MCP tools reference and the Python SDK documentation each have a dedicated slash command. For help getting set up, a user runs:

```
/goodmem:help
```

The complete MCP tools reference is reached with:

```
/goodmem:mcp
```

Python SDK documentation comes from:

```
/goodmem:python
```

These three commands belong to GoodMem, the Claude marketplace plugin for storing, retrieving and semantically searching AI agent memories.